**Q: Need the exact Compliance API type strings for the built-in Artifact toggles. List?**

These values appear as `type` in the `updates` array of a `ClaudeOrganizationSettingsUpdated` activity, returned by the Claude Compliance API's `GET /v1/compliance/activities`. Each one records a change to the organization setting that lets members create that built-in Artifact type.

| Artifact type | `type` value |
|---|---|
| Slides | `artifact_type_slides_enabled` |
| Design | `artifact_type_design_enabled` |
| Design systems | `artifact_type_design_systems_enabled` |
| Claude Docs | `artifact_type_docs_enabled` |
| Motion | `artifact_type_motion_enabled` |
| Dashboards | `artifact_type_dashboards_enabled` |

The Claude Docs string uses `docs` with no `claude` in it. Compare whole strings when matching, because a prefix test on `artifact_type_design` catches both Design and Design systems. All six carry `current_value` and `previous_value`, each an optional boolean or null.